**Choosing the Claude Opus 5.6 model ID for each platform**

A model ID is the string that tells a platform which model should serve a request. For Claude Opus 5.6, five of the six platforms listed here use `claude-opus-5-6`: the Claude API, Claude Platform on AWS, Claude Models on Google Cloud in both its Anthropic managed and Google managed forms, and Microsoft Foundry. The ID is fixed. It carries no date suffix, and no separate alias exists for it.

Amazon Bedrock is the exception. There the ID is `global.anthropic.claude-opus-5-6`, and it belongs to the `bedrock-runtime` endpoint, which offers the `InvokeModel` and `Converse` APIs. Claude Platform on AWS and Amazon Bedrock therefore take different strings for the same model.

Two other platforms add a step. Microsoft Foundry needs a Claude Opus 5.6 deployment, and requests send that deployment's name as the model ID. Foundry's Claude Opus 5.6 is hosted only on Anthropic. An application that now uses an Azure-hosted deployment of Claude Opus 5.5, Opus 5, Opus 4.8, Sonnet 5.6, Sonnet 5.5 or Sonnet 5 will have its prompts processed in a different place after the switch.

On Claude Models on Google Cloud (Google managed), the endpoint type matters. Claude Opus 5.6 is not served from regional endpoints, so code arriving from Claude Opus 4.6, Opus 4.5 or Opus 4.1 has to call a global or multi-region endpoint.